**An antibody control that the screen is known to see**

Some approved anti-PD-L1 antibodies are not seen by the screen in binder-gauntlet, a binder design skill in the anthropics/life-sciences repository; `backtests.md` §1 lists which ones. The PD-L1 reference panel includes a positive control that the screen is known to see: the Fv of an approved anti-PD-L1 antibody, built as one chain (VH–linker–VL). That single chain is a construction, explained in the same backtests entry, and its parts are the heavy and light chains of PDB 5GRJ.